**Q: Won't Claude get confused if five old reminders pile up in the chat? I can't use the `clear_at` beta, so they'd never expire.**

On Claude API models with preserved thinking, such as Claude Fable 5.2, the model acts on the newest reminder, so the older ones can stay. Without beta `mid-conversation-system-clear-at-2026-08-21`, append each reminder as a `text` block after the `tool_result` blocks, inside the same user message. Leave the earlier copies exactly as sent. Preserved thinking checks every `thinking` block against the messages before it, so deleting or rewording a past reminder would invalidate the reasoning that follows. If you run Sonnet 5.5, limit the frequency: a reminder should not follow every tool result, and that warning covers this text-block form as well.